`deniedMcpServers`, as filled in by the HIPAA settings example in anthropics/claude-code, names the built-in browser, computer use and IDE servers. The MCP allowlist never evaluates those three. Denying `ide` has a visible cost in terminal sessions: Claude Code (local mode) no longer connects to VS Code or a JetBrains IDE, so `/ide`, IDE diff views, selection context and diagnostics stop working.